When a call involves someone missing from Salesforce, adding the contact and logging the activity against it can be a single request. The user can supply what they know, such as a job title, and point to the email signature in the calendar invite for the remaining details. Claude in Chrome, available to all paid plan users, creates the contact and attaches the call activity to it in one step.